Fakechat, a plugin for Claude Code, serves as a test surface. Its stated purpose is testing the channel notification flow, and it does this by offering a web chat hosted on localhost, that is, on the same computer the user is working on. The listing in the Claude plugin marketplace sums it up as a "Localhost web chat for testing the channel notification flow."